Twenty-four tools appear on the Claude marketplace listing of one presentation plugin, and all but one of them have names starting with `createSdkPresentation`. Those 23 divide by name into an Anchoring group, a Data group and a Slide group, as in `createSdkPresentationAnchoringSnap`, `createSdkPresentationDataValidate` and `createSdkPresentationSlideTextEdit`. The single exception is `createPresentation`. This tool set belongs to the Zoho Show plugin for Claude.